**Changing a fixed field partway through a Claude Messages API Thread**

A Thread in the Claude Messages API stores values for fields that have to remain constant from one turn to the next. When a request sends a different value for one of those fields, it is refused with status 400, and the message identifies every field that does not match. Restoring the stored values resolves the error. If the new values are intended, they take effect by replaying the entire conversation with `thread: {"type": "create"}`. The refusal has the error code `thread_fingerprint_mismatch`.